The Brightcove MCP server, which connects Claude to a Brightcove video account, lets users manage playback authorization, playback rights and delivery rules. Cloud Playout channels and SSAI ad configurations can be managed through it as well. The server also works with four other named parts of Brightcove: Gallery, Interactivity, Audience and Social. The Claude marketplace offers it as the Brightcove plugin.